**Wasn't AirOps built on the Claude Agent SDK from day one?**

No. AirOps started with Claude's API for content workflows and adopted the Claude Agent SDK, a collection of tools for building agents on top of Claude Code, afterward. Its early customer results came from a workflow builder that needed a human to identify which page was underperforming, decide what to do, trigger the workflow and verify the output. That approach works for updating dozens of pages. Most teams, according to Anthropic's case study, need to handle thousands of pieces of content across multiple brands, channels and competitive contexts that shift daily. To meet that scale, AirOps shifted its product from a workflow tool to an agent runtime built on Claude and the Agent SDK.